Stream-first is the ordering pattern for Claude Managed Agents sessions in which the event stream is opened before the message is sent. It exists because a session's stream delivers only the events that occur after it opens. With the beta methods of the TypeScript SDK, that means awaiting `events.stream` and then calling `events.send` while the stream is live.

```typescript
const stream = await client.beta.sessions.events.stream(session.id);
await client.beta.sessions.events.send(session.id, {
  events: [{ type: "user.message", content: [{ type: "text", text: "Review the auth module" }] }],
});
```